**My custom tool sometimes returns an empty string and sometimes blows up. What do I report to the Claude Managed Agents session from C#?**

Both cases use the same event as a normal result: `BetaManagedAgentsUserCustomToolResultEventParams`, with `CustomToolUseID`, `Content` (text blocks) and `IsError`. Replace empty text with a placeholder such as "(no output)". For an exception, send the failure message as the text and set `IsError` to true; the agent reads that text. Here `call` is the `BetaManagedAgentsAgentCustomToolUseEvent`, `RunCustomTool` is your code, and `Send` wraps the beta method `client.Beta.Sessions.Events.Send`:

```csharp
string text;
bool failed = false;
try { text = RunCustomTool(call.Name, call.Input); }
catch (Exception ex) { (text, failed) = ($"{call.Name} failed: {ex.Message}", true); }
await Send(new BetaManagedAgentsUserCustomToolResultEventParams
{
    CustomToolUseID = call.ID,
    Content = [new BetaManagedAgentsTextBlock { Text = string.IsNullOrEmpty(text) ? "(no output)" : text }],
    IsError = failed,
});
```